**Q: What is slide-templates.md in the Pitch Agent plugin? Is it a set of ready-made slide designs?**

No, it holds written guidance, not slide designs. The file sits at `plugins/agent-plugins/pitch-agent/skills/pitch-deck/reference/slide-templates.md` in Anthropic's GitHub repository `anthropics/financial-services`, and it is a reference file for the pitch-deck skill of the Pitch Agent plugin. Its title is "Content Mapping Reference", and its purpose is to explain how to map source data, such as market figures and company descriptions, onto the sections of a pitch deck template. The file describes its own process as template-agnostic: "these principles apply regardless of the specific template design." The same guidance is therefore meant to work with differently designed templates, and it does not depend on one particular layout.